Some identity providers place the user ID inside another claim, as in `{"profile": {"id": "u-42"}}`. A self-hosted Claude Managed Agents server can still identify that caller. In the provider's `auth.issuers` entry, write the location as a JSON Pointer, which is a name that begins with `/`, and give it to `subject_claim`. Nested group lists are reached the same way through `groups_claim`. When neither field is set, the server takes identity from the `sub` claim and group membership from the `groups` claim.

```yaml
subject_claim: /profile/id
```